# Decision guide: `ref/prompt` or `ref/resource` in an MCP completion request

Completion lets a Model Context Protocol (MCP) server propose contextual values for an argument that a user is filling in. Under specification version 2026-07-28, the client sends `completion/complete`, and the `ref` field of its params tells the server what the argument belongs to. There are two choices.

| The argument belongs to | `type` | Data type | Identified by | Example |
| - | - | - | - | - |
| A prompt | `ref/prompt` | `PromptReference` | name | `{"type": "ref/prompt", "name": "code_review"}` |
| A resource template | `ref/resource` | `ResourceTemplateReference` | URI or URI template | `{"type": "ref/resource", "uri": "file:///{path}"}` |

Choose `ref/prompt` when the user is supplying arguments for a named prompt. Choose `ref/resource` when the user is filling in a resource template; its `uri` field accepts either a URI or a URI template.

Whichever reference you pick, the params also contain `argument`, an object with two members: `name` for the argument being completed and `value` for its current text, as in `{"name": "language", "value": "py"}`.

The second decision is whether to add `context`, which is optional. When the prompt or URI template takes multiple arguments, clients should report earlier completions in `context.arguments`, keyed by argument name. A user who already chose Python and is now typing `fla` for `framework` would be represented by `"context": {"arguments": {"language": "python"}}`, and the suggestion returned is `flask`.

The snippets here show individual fields only. A full request MUST also include the required `_meta` fields.